**`allowedPluginMarketplaces[].manifestSha256` in Claude Desktop**

`manifestSha256` is a `string` subfield of an `allowedPluginMarketplaces` entry, added in beta in Claude Desktop v1.32352.0 on 2026-08-17. It holds the SHA-256 digest of the exact hosted `marketplace.json` that a `url` marketplace (one whose `source` is `url`) may serve. If the served manifest has any other digest, it is refused. The subfield is required when the entry's `installationPreference` is `auto_install` or `required`.